# Which Claude Tag channel setting fits the need?

Through the Claude Tag API, in beta for organizations on a Claude Enterprise plan, each Slack channel has a `settings` object. Start from what you want to control and pick the matching field.

**Should Claude be on in this channel at all?** Use `enabled`, set to `true` or `false`.

**Does Claude need standing guidance here?** Write it in `instructions`. Claude reads this text in every session, and the limit is 8,192 characters.

**Should sessions use a particular model?** Set `model`, which names the model that new sessions start on.

**Where should sessions run?** `environment_id` identifies the environment.

**Will Slack guests or another company be present?** That is the job of `guest_policy`, which governs what Claude does while a Slack guest is in the channel and in channels shared with another company. Choose among `{"type": "restrict"}`, `{"type": "channel_only"}`, and `{"type": "allow"}`.

**When should Claude speak up?** `reply_mode` controls when Claude replies. It has four values: `{"type": "automatic"}`, `{"type": "mention_only"}`, `{"type": "always_awake"}`, and `{"type": "thread"}`. Unlike the other fields, it can't be cleared with `null`; to undo a choice, send `{"type": "automatic"}`.

Both `guest_policy` and `reply_mode` take an object with a `type` key rather than a bare string, as this request body shows:

```json
{
  "settings": {
    "guest_policy": {"type": "restrict"},
    "reply_mode": {"type": "mention_only"}
  }
}
```

Before standardizing on one configuration, keep in mind that some values aren't available in every channel or organization.